**Q: Am I right that the Synthflow connector handles more than call transfers when it comes to what a voice agent can do? I thought texting and bookings were in there too.**

Yes, both are included. Synthflow builds and operates AI voice agents that make and take phone calls, and its connector in the Claude marketplace can manage those agents' actions. The listing names five kinds of action: SMS, call transfers, bookings, custom API calls and data extraction. Texting falls under SMS, and bookings are their own item. The two you didn't mention are custom API calls and data extraction. All five are managed from your AI assistant once the connector has brought in your Synthflow workspace.